**Q: I'm new to AI security tooling and saw "Forever" named as a Claude integration. What does it do?**

Forever keeps a record of agent activity, and it uses the Claude Compliance API to bring Claude Enterprise conversations and activity logs into that record. Security teams gain visibility into what Claude agents and chats are doing, so they can apply their security standards and investigate risky actions.

The Compliance API is the interface that security and compliance platforms build on so that your team can monitor Claude within tools it already uses. For a Claude Enterprise organization, only the Primary Owner can enable it, from Organization settings > API. The Primary Owner can create a key covering every linked organization, and Owners can create keys limited to their own organization.